**How long is the Claude Academy course for scientists, and do I get a badge at the end?**

AI Fluency for Scientists, which is currently in beta on Claude Academy, has 40 lessons and takes about 3 hours in total. It does not award a completion badge, so take it for the skills rather than for a credential. The course is a structured program that teaches you to approach your scientific work in an AI-fluent way. Individual lessons are short, between 2 and 7 minutes each, and most of them are hands-on exercises that you carry out in Claude.